**Giving an agent access to databases, Slack or GitHub without custom tools**

A developer who wants a Claude Agent SDK agent to run database queries, work with the Slack or GitHub APIs, or reach some other service can skip building each tool by hand. An open standard exists for linking AI agents with external tools and data sources, and the Agent SDK supports it. That standard is the Model Context Protocol (MCP), and the agent is extended by configuring MCP servers.